**Logging the cost of a budget-capped run before the exception (Claude Agent SDK)**

When a turn reaches its spend cap, two things happen in order. The loop receives a result message whose `subtype` is `error_max_budget_usd`, along with `total_cost_usd`, and then an exception follows. The final cost can thus be logged inside the loop, while try/catch in TypeScript or try/except in Python handles what comes next. This ordering is how single-shot `query()` treats error results. The code assumes TypeScript SDK v0.3.219 or newer, matching Python SDK v0.2.127.

```typescript
import { query } from "@anthropic-ai/claude-agent-sdk";

try {
  for await (const message of query({
    prompt: "Audit every service in this repo for unhandled promise rejections",
    options: { maxBudgetUsd: 5 },
  })) {
    if (message.type === "result") {
      console.log(`${message.subtype}: $${message.total_cost_usd}`);
    }
  }
} catch (error) {
  console.error(`Session ended with an error: ${error}`);
}
```